**How to explain MCP to a non-technical colleague**

These steps give a short, accurate account of the Model Context Protocol (MCP) to someone who uses AI applications but doesn't build them.

1. **Begin with a familiar object.** Point to a USB-C port. It is a standardized way of connecting electronic devices. Then say that MCP is like a USB-C port for AI applications, because it is a standardized way of connecting those applications to external systems, meaning the data and tools that live outside the application.

2. **Give an everyday example.** Many colleagues will recognize calendars and notes. Through MCP, an agent can access a person's Google Calendar and Notion, and this makes it a more personalized AI assistant.

3. **Add an example that ends in a physical object.** MCP can enable AI models to make 3D designs on Blender and print those designs with a 3D printer. This case shows that the connection lets a model carry out tasks as well as read information.

4. **Answer the question "What do I get out of it?"** For end-users, the result of MCP is AI applications or agents that are more capable. They can access the user's data, and they can take actions on the user's behalf when necessary.

5. **Check understanding.** Ask the colleague to name the external systems in the two examples. The expected answer is Google Calendar and Notion in the first, and Blender and the 3D printer in the second.